**Newbie worry: I keep clicking Test connection while debugging my Inference hooks server. Could that trip the circuit breaker?**

Click away; the test prompt from **Test connection** doesn't count toward the breaker, which stops enforcement after sustained webhook failures. Getting that prompt right matters later, though. Inference hooks, available to Claude Enterprise organizations, reuses the same synthetic prompt to check whether a tripped server has recovered. You can spot it because `source.application` is `config-test`. It carries no user content and is signed like any other request, so verify it and answer with a normal verdict. Your AI security server must answer it even if it handles only files.